Reviewing a teammate's code, a backend developer at a media company notices that the part which edits stored Claude Tag logins reuses some type names from elsewhere but not others. He wants to confirm which names are right.

The relevant type is `BetaClaudeTagBundleCredentialAuthUpdate`, which describes how a Claude Tag Bundle credential authenticates. A Bundle holds credentials for the sessions that use it. The type is one of four:

```
BetaClaudeTagBundleCredentialBearerAuthParam
BetaClaudeTagBundleCredentialBasicAuthParam
BetaClaudeTagBundleCredentialGCPServiceAccountKeyAuthUpdate
BetaClaudeTagBundleCredentialOAuth2JWTBearerAuthUpdate
```

The mix of endings is correct. The bearer and basic types end in `Param` and are the same two that appear in `BetaClaudeTagBundleCredentialAuthParam`. The GCP service account key type and the OAuth2 JWT bearer type end in `Update`, and they differ from the `Param` versions in that other set.